`MerchantAgent.stream_turn` and `MerchantAgent.update_memory` are the two calls a host makes for one merchant agent turn in Anthropic's `commerce-agents` repository. The host keeps one `MerchantSessionState()` per session, which holds provenance and approval marks. It also builds a `MerchantSessionContext`, whose `operator` value is stamped on the changes that the session stages. Events are converted with `to_sse` from `commerce_common.streaming`. After the reply, `update_memory` runs its extraction on `memory_model`.

```python
from commerce_common.streaming import to_sse
from merchant_agent import MerchantSessionContext, MerchantSessionState

state = MerchantSessionState()
session = MerchantSessionContext(session_id=sid, merchant_id=mid, operator=who)
async for event in agent.stream_turn(messages, session, state):
    send(to_sse(event))
await agent.update_memory(messages, session)
```